# Practice problems: CMEK timing and AWS key policies

These exercises cover customer-managed encryption keys (CMEK) on Claude Platform and Claude Platform on AWS. Under CMEK, your key wraps the data keys that Anthropic uses to encrypt stored data.

**Problem 1.** A workspace has handled requests for months. An administrator attaches a key at 9:00, and a file is uploaded at 11:00. Which key protects the file?

*Answer.* It may still be Anthropic's. In a workspace already in use, a new key can take up to a day to take effect, and data written in the meantime stays under Anthropic's key.

**Problem 2.** Two days later the key is in effect. Are last month's chats and sessions now covered by it?

*Answer.* No. A CMEK key protects only data written after it takes effect. Prior chats, files and sessions stay under Anthropic's key and are not re-encrypted.

**Problem 3.** How can the administrator avoid the waiting period?

*Answer.* Create a new workspace and attach the key before it receives any request. The key then takes effect with the first request, which is why Anthropic recommends a new workspace.

**Problem 4.** The administrator wants the AWS KMS key policy to name the new workspace and copies in its ID beginning with `wrkspc_`. Is that the right value?

*Answer.* No. An AWS KMS key policy names workspaces by compartment ID, the UUID that Anthropic gives each workspace for encryption. The `wrkspc_` workspace ID is a different identifier.